**Q: I want our logs to show each Claude upload's ID next to the time it stops being usable. Do I have to compute that from the seconds I passed in? C#, Files API.**

There's no need to calculate it. The `FileMetadata` that `client.Files.Upload` returns carries the expiry time in `ExpiresAt`. With the upload result in a variable named `temporary`, one line prints both values:

```csharp
Console.WriteLine($"{temporary.ID} {temporary.ExpiresAt}");
```

Your logging should allow for files that never expire. Through `client.Files` with no beta header (Anthropic C# SDK 12.41.0 or later), `ExpiresAt` is `null` when the file has no expiry. Requests that still send the old beta header `files-api-2025-04-14` behave differently: they get the field back only when an expiry is set. The expiry itself comes from `ExpiresInSeconds` on `FileUploadParams` at upload.